An endpoint detection and response (EDR) sensor running in the local Claude Cowork virtual machine (VM) can see activity and content inside the VM. That content can include prompts, files, and Claude's responses. The sensor sends data to the EDR vendor; Anthropic doesn't receive or control it, and the vendor does not handle it on Anthropic's behalf. Running such a sensor on Claude Desktop is a beta feature for Team and Enterprise plans.